While experimenting, Rafael switched off internet access for his Claude Code cloud environment. Now the Ruby gems and Python packages that used to install at startup all fail.

Those installs run in the environment's setup script, a Bash script executed before Claude Code launches, and package installs have to reach their registries. With network access set to **None**, registry installs fail unless they use a network secret, a credential such as an API key or token saved in the environment for a host. The default level, **Limited** with **Allow package managers** checked, covers common package registries, including npm, PyPI, RubyGems, and crates.io. Returning to that combination lets Rafael's script reach RubyGems and PyPI again. Cloud sessions come with Pro, Max, Ultra, and Team plans, and with Enterprise seats that include Claude Code.